`Verified` lines are what you count after running the cosign loop over a Claude Enterprise MCP tunnel release. The loop runs `echo "Verified $REF"` for each artifact that passes its signature and provenance checks, and the artifacts are the Helm chart, `tunnel-gateway`, and `tunnel-client`. Three lines mean you deploy by those digests, copying the release to your private registry if you use one. Any smaller count means you don't deploy the release.